`response.content` on a Claude API response in the Python SDK holds content blocks, each with a `type`. The Claude Cookbook recipe "Using Haiku as a sub-agent" (March 13, 2024) iterates over those blocks, keeps only the ones whose `type` equals `"text"`, and concatenates their `text` values into one string. It applies this expression to replies from both Claude Haiku 5.5 and Claude Opus 5.5.

```python
"".join(block.text for block in response.content if block.type == "text")
```